**How to rerank contextual retrieval results with Cohere in Python**

Reranking is a two-stage retrieval method: a fast search gathers more candidates than needed, and a slower, more accurate model scores them and keeps the best few. The Claude Cookbook guide "Enhancing RAG with contextual retrieval" (published September 13, 2024) applies it on top of contextual embeddings, where each chunk has a generated description of its context added before embedding.

In the code below, `db` is the guide's `ContextualVectorDB` instance, `query` is the search text and `k` is the number of results wanted.

```python
import os
import time
import cohere

co = cohere.Client(os.getenv("COHERE_API_KEY"))

semantic_results = db.search(query, k=k * 10)

documents = [
    f"{res['metadata']['original_content']}\n\nContext: {res['metadata']['contextualized_content']}"
    for res in semantic_results
]

rerank_response = co.rerank(
    model="rerank-english-v3.0", query=query, documents=documents, top_n=k
)
time.sleep(0.1)  # Rate limiting

retrieved_docs = []
for r in rerank_response.results:
    original_result = semantic_results[r.index]
    retrieved_docs.append(
        {"chunk": original_result["metadata"], "score": r.relevance_score}
    )
```

1. **Over-retrieve.** Ask the vector database for ten times the final count, so a request for 10 results starts from 100 candidates.
2. **Build the documents.** Put the original chunk first, then a blank line, then `Context:` and the generated context. The reranker sees both parts.
3. **Rerank.** Cohere's `rerank-english-v3.0` scores the candidates, and `top_n=k` limits the response to the top k. A 0.1-second pause after each call handles rate limiting.
4. **Map back.** Use each result's `r.index` to find the matching entry in `semantic_results`, take its metadata, and record `r.relevance_score` as the score.

This pipeline fits systems that need maximum accuracy and can tolerate delay. It reached 95% Pass@10 (the correct chunk in the top 10) on the guide's codebase dataset, at the price of 100-200 ms of extra latency and about $0.002 in API cost per query.